Before asking Claude to draft an implementation plan, an engineer needs little in place: Claude Code has to be able to access the repository, and the intent artifact (`intent.md` or `spec.md`) should be on hand when there is one. Having a `CLAUDE.md` file is also helpful. These are the starting conditions that the AI-native SDLC playbook from Claude Academy lists for its plan mode play.